Hundreds of hours of manual work left one research team too drained to advocate for its own findings. Dozens of interviews and hundreds of thousands of words had to be processed by hand for the "State of Electronic Music" report, an effort that was hard to justify commercially. "By the end of the report creation process, we lacked the energy for the crucial advocacy phase after publication, limiting its impact," said David Boyle, recalling the period before his company, Audience Strategies, adopted Claude.